Keiko runs the software for a museum archive. Her workaround has been manual: when a researcher asks about the long collection catalogue, she finds the right pages herself and pastes them into a prompt for Claude. She wants her application to do that step automatically.

Retrieval Augmented Generation (RAG) automates exactly this, in two stages. The first is preprocessing, in which the catalogue is divided into smaller pieces called chunks. The second happens at question time: the application looks for the chunks most relevant to what the researcher asked and builds a Claude API prompt containing only those. Keiko therefore needs to build both the chunking step and a search mechanism, and she should keep in mind that the selected chunks might not hold all the context Claude needs.